**Q: I've covered equities for years, so I'd guess the initiating-coverage skill's valuation charts go beyond DCF to comps and price targets. Am I right?**

You are. The Valuation section in the chart set for Task 4 (Chart Generation) of the initiating-coverage skill, in Anthropic's anthropics/financial-services repository, has seven charts, and only two have DCF (discounted cash flow) in their titles:

- chart_28: DCF Sensitivity Heatmap
- chart_29: DCF Valuation Waterfall
- chart_30: Trading Comps Scatter Plot
- chart_31: Peer Multiples Comparison
- chart_32: Valuation Football Field
- chart_33: Price Target Scenarios
- chart_34: Historical Valuation Multiples

Charts 30 and 31 use the comparable companies data from Task 3. Within this group, chart_28 and chart_32 are marked mandatory.